# Questions and Answers: Asking Claude for Manufacturing to Schedule a Report

**What happens if a customer asks the plugin to schedule something?**
The scheduling document of the Claude for Manufacturing plugin defines the honest answer: explain what the run needs and how the customer can trigger it on their own side. In its phrasing, "here is what the run needs, here is how to trigger it on your side."

**Who is responsible for what?**
The work has two halves, and neither can be missing. The host supplies the trigger, which is anything that wakes a Claude session on a cadence. The plugin supplies a run fit for unattended execution, one that puts no questions to anyone, is idempotent (repeating it for the same day replaces the report), and reports its gaps instead of stalling on them.

**Which triggers can the customer use?**
No scheduler comes with the plugin, and any mechanism that starts a session on a cadence will do. A customer who runs Claude Code can use its own scheduling where that is available to them. The operating system can invoke Claude headlessly through cron, systemd timers or Task Scheduler, with a prompt like "run the morning production report for yesterday". A person can also ask for the report.

**Can a skill confirm that the schedule is set?**
No. A skill may not claim that it schedules itself, and it may not report a scheduled run as having happened. "I have scheduled the morning report" would be false, and no skill says it.

**Why do skills still describe the run as overnight?**
Overnight is the intended cadence, and it shapes the production-day boundary, the freshness banner and the fallback date range. A skill may use that description and may say it is safe to run unattended.